The lone technician at a public library system wants a spare server fully quiet, with no containers left and no scheduled job firing tomorrow. Another server keeps answering Claude's catalog searches for librarians.

To stop a departing Docker Compose install of a Claude Enterprise MCP tunnel, work in its deployment directory. Stop the tunnel client, then remove the containers:

```bash
docker compose stop tunnel-client && docker compose down
```

Next, remove any daily renewal of this install from the host's schedule.

The directory may have been used by more than one Compose project. If `docker compose ls -a` shows other projects from it, repeat the command for each one, adding `-p <name>` after both uses of `docker compose`:

```bash
docker compose -p <name> stop tunnel-client && docker compose -p <name> down
```